**Reading a plugin record from the Claude Enterprise Plugins API, field by field**

`GET /v1/organizations/plugins` returns one object per plugin in a Claude Enterprise organization. This trimmed record shows the fields that carry the core concepts:

```json
{
  "name": "sales-toolkit",
  "served_version_id": "pluginver_01Km7tL4pR9xF5sU2zV3jP6q",
  "served_version_pinned": true,
  "latest_version_id": "pluginver_01Jd5sK2nQ8wE4rT6yU1iO3p",
  "components": [
    { "type": "skill", "name": "account-research", "description": "Researches a customer account before a call." },
    { "type": "mcp_server", "name": "crm", "description": null }
  ]
}
```

**`name`.** A plugin is a package that extends Claude for the organization's members. Its name is unique within its marketplace, the container it lives in.

**`components`.** This plugin has two, but any combination of six kinds is allowed:

- Skill: instructions and files that Claude loads when a task calls for them.
- Command: a saved prompt, run by typing `/` and the command's name.
- Agent: a helper assistant with its own instructions, which can take part of a task from Claude.
- Hook: an action triggered automatically by a session event, such as the moment before Claude uses a tool.
- MCP server: a Model Context Protocol connection to another system's tools and data.
- CLI: a command-line program that the plugin lets Claude run.

**`latest_version_id` and `served_version_id`.** Each upload produces a new, immutable version, whether it arrives through the API, claude.ai or a Git synchronization. The first field points to the newest version, and the second points to the one members receive.

**`served_version_pinned`.** The default is `false`, and the served version then normally follows the newest one. Here the value is `true`, and a newer version is stored without being served. The Java and PHP SDKs call this field `servedVersionPinned`, and the C# and Go SDKs call it `ServedVersionPinned`.